Priya maintains a small web service and keeps two skills in Claude Code, one that writes tests and one that fixes a GitHub issue by number. A skill is a `SKILL.md` file of instructions that she invokes with `/skill-name`. For each bug she sends two messages and types the issue number twice.

At the Claude Code prompt in her terminal, she can stack both skills at the start of one message:

```text
/write-tests /fix-issue 123
```

Both skills load, and each one receives the trailing text `123` through its `$ARGUMENTS` placeholder.

The trick doesn't carry over to her automation scripts. When the same line goes through `claude -p` or the Agent SDK, Claude Code loads only the first skill. `/write-tests` would then get `/fix-issue 123` as its arguments, and the fix-issue skill wouldn't load from that line.